**"Holds" and "Unclear" outcomes of a merge**

The merge step of Anthropic's single-agent-loop-kit defines what Claude recommends at the check-in, where the person makes the call. If the merge holds, Claude recommends keeping it. Once it is kept, the old pair's code and prompts are deleted, and the merged agent gets a row in the inventory and its own verdict. A result is unclear when it is worse by a single rep on a task the merge should not touch, with no cause in the trace; Claude then recommends more reps.